**Code review: a Plugin cleanup script in bash**

This script was submitted by a Claude Enterprise team. It calls the Delete Plugin endpoint of the Claude Plugins API, which is not offered to Claude Platform (Claude Console) organizations or to organizations with HIPAA readiness enabled. The file `all_ids.txt` lists the organization's Plugin IDs, and `pipeline_ids.txt` lists those the team's pipeline created.

```bash
for PLUGIN_ID in $(grep -vxFf pipeline_ids.txt all_ids.txt); do
  curl https://api.anthropic.com/v1/organizations/plugins/$PLUGIN_ID \
      -X DELETE \
      -H 'anthropic-version: 2026-10-21' \
      -H "Authorization: Bearer $ANTHROPIC_API_KEY" | jq -r '.id'
done
```

**Blocking: the selection rule.** The `grep` picks every Plugin that the pipeline did not create, and that alone is no reason to delete one. An administrator or a member might have added it in claude.ai. The endpoint permanently deletes organization-owned and member-owned Plugins alike, including those of members who have left the organization. Please loop over a list that someone has approved.

**Blocking: no pacing.** Delete Plugin is limited to 60 requests per minute per organization, and every Plugins API request that creates, changes or deletes something counts against that same allowance. The loop runs without a pause, and it competes with the pipeline's own writes. Add a delay that leaves room for them.

**Change requested: deprecated field.** The `jq` filter reads `.id`, which is deprecated in the `DeletedPlugin` object. Read `.plugin_id`; both always hold the same value.

**Suggestion: confirm success.** A successful call answers HTTP 200 with `type`, `plugin_id` and `id`, and `type` is always `plugin_deleted`. Logging both useful fields makes a failed deletion visible:

```bash
jq -r '"\(.type) \(.plugin_id)"'
```